Lucía, a freelance mobile developer, wants Fable to weigh in on architecture decisions while Sonnet does the daily coding. Her account won't let her set that up until she agrees to something about billing.

The arrangement she wants is Claude Code's advisor tool, a deprecated feature in which Claude consults a second model at key moments. On some plans, Fable usage bills to usage credits, and Fable as the advisor bills the same way. An account that requires the consent to bill Fable usage to usage credits must accept it first. She runs:

```
/model fable
```

She then chooses to continue on Fable. Claude Code records the consent and also saves Fable as her selected model, so she needs `/model` again to return to Sonnet. After that, she selects Fable as the advisor with `/advisor fable`. Fable models require Fable access.